An event-planning service passes each client's conversation among several Claude models. Its engineer is swapping Claude Sonnet 5.5 for Claude Sonnet 5.6 and assumes the newer model shares reasoning at least as freely in both directions.

That holds in only one direction. Reasoning travels in thinking blocks, and reading and handing off follow separate rules.

Incoming, Claude Sonnet 5.6 accepts more. It reads thinking blocks from Claude Opus 5.5 and Claude Opus 5, which Claude Sonnet 5.5 can't read.

Outgoing, it reaches fewer. Blocks from Claude Sonnet 5.5 carry over to several other models, while blocks from Claude Sonnet 5.6 carry over only to Claude Opus 5.6. The API drops them from requests to other models.

So a handoff from Claude Opus 5.5 into the Sonnet step now keeps its reasoning, and a handoff out of it keeps reasoning only toward Claude Opus 5.6.